**Q: Funny thing I heard: the original Claude Haiku 3 outlived Haiku 3.5. True?**

True, by two months. These four retirements took place in early 2026:

| Model | Full ID | Retired |
|---|---|---|
| Claude Opus 3 | `claude-3-opus-20240229` | Jan 5, 2026 |
| Claude Haiku 3.5 | `claude-3-5-haiku-20241022` | Feb 19, 2026 |
| Claude Sonnet 3.7 | `claude-3-7-sonnet-20250219` | Feb 19, 2026 |
| Claude Haiku 3 | `claude-3-haiku-20240307` | Apr 20, 2026 |

None of them is available now on the Claude API, Claude Platform on AWS, Claude Models on Google Cloud (Anthropic managed) or Microsoft Foundry, which are the platforms these dates cover. Amazon Bedrock and Claude Models on Google Cloud (Google managed) set their own schedules. The current Haiku is Claude Haiku 5.5.